**Gmail sign-in fails after adding its URL by hand**

Emily Ismail wants Claude Code to draft customer emails. She added the URL of the Gmail connector with `claude mcp add` under the name `gmail`, tried to sign in, and got `is Anthropic-hosted and doesn't support local OAuth`.

The Gmail, Google Calendar, and Microsoft 365 connectors are MCP servers that Anthropic hosts, and they have to be connected on claude.ai. Putting the URL in `.mcp.json` produces the same error at sign-in.

Emily first deletes her own entry:

```bash
claude mcp remove gmail
```

Next she connects Gmail at claude.ai/customize/connectors. The connector then appears in Claude Code automatically, given that her active authentication method is a claude.ai subscription login, and she can see it in `/mcp`.